**Halt results**

A halt result answers a call that was skipped because an earlier call in the same turn failed, in Claude's browser use tool (`browser_toolset_20260801`). It sets `is_error` to `true` and uses fixed text that must match exactly:

```json
{
  "type": "tool_result",
  "tool_use_id": "toolu_01Ez4kLb1nQ2vXo8sJ9pWm3c",
  "toolset_name": "browser",
  "is_error": true,
  "content": "Not executed: an earlier action in this turn failed."
}
```

The failed call itself gets your application's own error text. A click-type-Enter turn whose opening click fails therefore produces one error result and two halt results.